**Is there a Claude plugin for looking up French companies?**

Yes. Contract-Factory — Sociétés & SIREN is listed on the Claude marketplace at claude.com and is built for looking up official data on French companies. Its information comes from France's National Business Register, called in French the Registre National des Entreprises and abbreviated RNE. The listing's French tagline reads "Infos officielles des entreprises françaises (RNE)", which translates to official information on French companies from the RNE. The listing carries a description in both French and English, along with an "Add to Claude" link.